`redacted_thinking` blocks and `thinking` blocks stop being valid when a conversation is restarted as a new message thread with a different `system` or `tools`. Message threads are a Claude Messages API beta (header `message-threads-2026-08-12`) that keeps a conversation on the server for a short time. The rule covers Claude Fable 5.2, Claude Mythos 5.2, Claude Fable 5.1, Claude Mythos 5.1, Claude Opus 5.6, Claude Opus 5.5, Claude Sonnet 5.6, Claude Sonnet 5.5 and Claude Haiku 5.5. On these models, the create request that opens the new thread can return a 400 unless every block of both types is left out of the conversation.